Tomás, a detection engineer, turned on detailed tool logging and then searched his event store for the web address that a teammate's automation calls. He found command strings and tool names, but no address. The automation is an HTTP hook in Claude Code, and the gap is expected: setting `OTEL_LOG_TOOL_DETAILS=1` alone does not put an HTTP hook's URL into Claude Code's OpenTelemetry data.

A hook's configuration shows up in one place only, `hook_definitions`, and getting it also requires detailed beta tracing. Tomás therefore needs detailed beta tracing in addition to `OTEL_LOG_TOOL_DETAILS=1`, and he should look in `hook_definitions` for the configuration. The tool-details variable carries a warning: what it adds can be as sensitive as the session, so the collector must be approved to hold that content.